**Text exported for `added_as_context` blocks**

An `added_as_context` block, meaning text added to a human message as context for the assistant, may or may not carry its wording in the Claude Compliance API's Get chat messages response. When the block is one of the app's own notes for the assistant, the wording is not exported and `text` is empty. Other added text is exported and can include content that the user or their app chose. For messages sent before 2026-10-09, notes are exported in full.